**My understanding is that Polywhaler's Smart Money ranking is just an algorithm's estimate, not a vetted judgment of traders. Correct?**

That is correct. Polywhaler describes its Smart Money scores as algorithmic estimates from public trading activity, and says that they are not findings about any person and not financial advice.

Through the Polywhaler plugin for Claude, the Smart Money data has three parts. The first is a ranking of wallets by Smart Money Score. The second is what those ranked wallets are buying. The third is net whale flow by category, where whale flow means the flow of large prediction market trades that Polywhaler tracks. You can ask Claude about any of the three once the plugin is connected.